**Finding which access grant caused an External Storage check to fail**

After a registered bucket fails a verification check in the Claude API's External Storage beta, the customer can learn which part of the access grant the check concerns. For a Google Cloud bucket, that part is the grant to one of Anthropic's service accounts, while for AWS it is an IAM role created during setup. A name such as `ingest` identifies it, and `null` appears when no such part is involved. The field carrying this value is `role` on `BetaExternalStorageFailedCheck`.